**Welcome memo for an engineer taking over Claude network automation**

You now own the scripts that manage our IP allowlist, which is the set of address ranges from which Claude accepts our organization's requests while the feature is on. Here is the background you need.

The scripts call the Claude Admin API. Its IP allowlist feature is in beta, so each request carries `anthropic-beta: admin-ip-allowlist-2026-10-22` along with the `anthropic-version` header. Callers that go through the SDK or the `ant` CLI get the beta header sent for them.

Three kinds of work suit this API. With the allowlist on, traffic from an unlisted address stays blocked until someone adds it, so a site that receives a new IP address needs an addition. Ranges that nobody uses any more can be removed. The list can also be read for an audit.

There is only one list. What the scripts read and replace is what appears on the settings page in the Claude Console or claude.ai. The on/off switch is outside their reach: if you are asked to enable or disable the allowlist, pass the request to someone who manages it, such as an admin or owner, who makes that change in settings.

Before running anything, find out which kind of organization the target list belongs to, because that decides the credential. A Claude Console organization uses Admin API credentials, and someone with only an individual Console account has to set up an organization first. A Claude Enterprise organization uses an Enterprise Admin API key, which the primary owner creates in claude.ai inside that organization. Such a key reaches that organization's list and no other.